**Q: I've administered Databricks for years, and my assumption is that adding the Genie connector to Claude doesn't let an agent get around Unity Catalog permissions. Is that correct?**

Yes, according to the Databricks Genie connector's listing on the Claude marketplace. The listing says, "Unity Catalog permissions are always enforced, so users and agents can only query data they're allowed to access." That statement names agents as well as users. So although Genie searches structured and unstructured enterprise data and writes SQL in response to Claude's natural-language questions, the listing's claim is that querying stays within the data that the user or agent is permitted to access.